**Q: I'm new here. IT set up my laptop, and when I start Claude Code it prints `Gateway login is configured in managed settings, but this Claude Code build does not include Cloud gateway support.` Did IT configure something wrong?**

The message points at your copy of Claude Code rather than at the configuration. Managed settings, the settings IT deployed to your laptop, tell Claude Code to sign in through your company's Claude apps gateway. The build installed on your machine is older than gateway support, so it can't follow that instruction. Update Claude Code to a release that includes Cloud gateway support.